**Q: Vanta, Rubrik, Snyk: do they integrate with Claude's Compliance API? Who else does?**

All three appear in Anthropic's list of providers with Claude Compliance API integrations. The Claude Compliance API gives enterprise security and compliance teams programmatic access to conversation content from Claude Enterprise and to activity events from Claude Enterprise and the Claude Platform. Anthropic's announcement, dated May 21, 2026 and later updated, also names BigID, Cato Networks, Cribl, Cyberhaven, Cyera, Elastic, Forcepoint, Mimecast, RelativityOne, SailPoint, Smarsh, Sumo Logic, Tenable, Trellix and Varonis, among many others. The full list of over 100 partner integrations is in the Help Center.